**Allowing or denying a domain mid-run**

A domain can be allowed or denied for a command that is already running in the sandbox, and the change applies from the next connection on every platform. It works because the filtering proxy looks at its lists on each request and rebuilds the resolved-address check from the newly accepted config line. The keys that behave this way are `network.allowedDomains`, `deniedDomains` together with `deniedDomainReasons`, `deniedResolvedAddresses`, `network.mitmProxy` and `network.tlsTerminate.excludeDomains`. Such updates reach the Anthropic Sandbox Runtime (`srt`) as config lines on the descriptor given to `--control-fd`.